**Worked example: planning a better volunteer intake process with Claude.ai**

An operations lead at a nonprofit follows the "Workflow improvement planner," a Claude Academy use case for Claude.ai filed under Operations and estimated at 15 minutes. Its purpose is to turn process pain points into a structured improvement plan and an AI-powered solution that saves time and increases capacity.

She opens by asking Claude for an artifact, a fillable planning template. Her prompt lists what its questions must cover: the current workflow, its pain points and bottlenecks, the inputs and outputs, what success would look like, and the constraints. She also specifies the format: clear sections, fill-in-the-blank areas, a file at completion that she can hand back to Claude, and closing instructions for using it.

After filling out the template, she returns it with a request for recommendations:

```
I've completed the workflow improvement template. Please review my
responses and help me understand: (1) How Claude can specifically address
the challenges I've outlined, (2) Which Claude features would be most
valuable (Extended Thinking, file creation, MCP connections), (3) A
practical step-by-step workflow I can implement, (4) Any templates or
examples I'll need.
```

MCP connections are links between Claude and outside tools such as Google Drive. With the improvement defined, she asks for what she needs to carry it out:

```
Based on the workflow improvement I've defined, create the specific
materials I need to implement this: example prompts I'll use, any
template files I should have, specific MCP connections to set up, and a
step-by-step guide I can follow.
```